Under deadline pressure, the engineer behind a code-migration agent reaches first for the bluntest fixes: pay for speed, have the model reason less, switch models, or cut off jobs that run longest. Nothing else about the Claude API integration has been tuned yet.

Those ideas correspond to the tradeoff latency levers: fast mode, effort, model choice, thinking off and limits on the longest task. They buy seconds with dollars, capability or answers, so each gives something up.

Unless another priority has been set, they are tested last. Request and display settings (caching, streaming, thinking display) go first, since they aim to leave the model's abilities unchanged. Loop and output changes (input tokens, the agent loop, output tokens) go second. When the engineer does reach the tradeoffs, each one goes through the eval so that the seconds gained can be weighed against what was surrendered.